Claude Tag API access is limited to Claude Enterprise organizations, and the API is in beta. Its beta header is `experimental-claude-tag-2026-10-21`. One job that the API covers is reading and changing the plugins of a Claude Tag Bundle, which supplies Claude with tools in the Slack channels and workspaces it's attached to. Those plugin operations carry the same beta status, header and Enterprise restriction as the rest of the API.